**A dashboard count that looks doubled**

After enabling tracing, a crossword-clue generator's dashboard lists every Claude request two times, and the developer starts hunting for a retry bug.

Often there is no bug. One request produces an Anthropic SDK span in your application and, with API tracing, a Claude API span, and the two have the same name. Look at the span kind or the `service.name` value to tell which is which.

A true duplicate appears when another library also traces the Anthropic SDK. In that case, turn off one of the two. To disable the SDK's OpenTelemetry spans for a single client in Python:

```python
quiet_client = Anthropic(open_telemetry=False)
```

Setting the environment variable `ANTHROPIC_OPEN_TELEMETRY=false` also turns the SDK's spans off. They are on by default.